Liam, a private chess coach on Claude Max, builds an opening-study guide for one paying student. He would rather not hand out a link that any of the student's friends could also open.

Inviting by email suits him. This feature for Claude artifacts is in beta on Pro, Max, Ultra, Team, and Enterprise plans. "Anyone with the link" lets in whoever holds the link, but an invitation works only for the person invited.

Liam opens the artifact, clicks "Share," enters the student's email address, and picks an access level: Viewer, Commenter, or Editor. The student signs in to Claude with that same address and opens the guide with the access Liam granted. The student needs a Claude account with that address first.